An infrastructure lead at a retail chain wrote an approved-server address in which a variable supplied the hostname, hoping to reuse the line across regions. Claude Code behaved as though the line weren't there, and the regional servers stayed blocked.

In Claude Code v2.1.219 or later, entries in `allowedMcpServers`, the list of MCP servers permitted to load, expand `${VAR}` references from two places: the environment Claude Code started with, and `env` values from managed settings, the administrator-controlled configuration. Project and user settings files don't supply those values. There is also a safeguard for `serverUrl` entries: if expansion would change the entry's scheme, host, or path scope, Claude Code ignores that entry. The lead replaced the variable with literal addresses, one per region, such as:

```json
{ "serverUrl": "https://mcp.example.com/*" }
```